A pull request for a car-wash chain's loyalty backend adds a small wrapper that stamps an extra header onto every agent-related request, along with a comment guessing at which namespaces to import. Both pieces of guesswork can go.

In the C# SDK, Claude Managed Agents methods live under `client.Beta`, and those methods attach their beta header themselves, so the wrapper is unnecessary. Namespaces follow the resource name: types for `client.Beta.Vaults` are in `Anthropic.Models.Beta.Vaults`. Code that sets up an agent and its environment therefore begins with two imports:

```csharp
using Anthropic.Models.Beta.Agents;
using Anthropic.Models.Beta.Environments;
```

The first covers types such as `BetaManagedAgentsModelConfigParams`, used with `client.Beta.Agents.Create`. The second serves `client.Beta.Environments.Create`. For a binding whose name is unknown, look it up in the SDK repository instead of guessing.